Fallback credit, the Messages API feature that discounts retrying a refused request on another model, has the same beta model list on four platforms: the Claude API, Claude Models on Google Cloud (Anthropic managed), Claude Models on Google Cloud (Google managed), and Microsoft Foundry (hosted on Anthropic). The ten models are Claude Fable 5.2, Claude Mythos 5.2, Claude Fable 5.1, Claude Mythos 5.1, Claude Fable 5, Claude Opus 5.6, Claude Opus 5.5, Claude Opus 5, Claude Sonnet 5.6, and Claude Sonnet 5.5.